The `message` object that Claude's Messages API returns for a PDF question has the usual shape, with `role` set to `assistant`. Claude's analysis of the document arrives as `text` blocks in `content`. Token consumption is reported in `usage` as `input_tokens` and `output_tokens`. The numbers in this sample reply from `claude-opus-5-6` belong to one example request:

```json
{
  "id": "msg_01Hfp8YuFjQ55VgWbpdHDehB",
  "type": "message",
  "role": "assistant",
  "model": "claude-opus-5-6",
  "content": [
    {
      "type": "text",
      "text": "This document is an addendum to the Claude 3 model card, reporting updated evaluation results. The key findings include..."
    }
  ],
  "stop_reason": "end_turn",
  "usage": {
    "input_tokens": 45000,
    "output_tokens": 300
  }
}
```